**One laptop refuses the agent file**

Two developers maintain a podcast show-notes generator built on Claude Managed Agents, with the agent and deployment defined as files in their repository. Syncing works on one laptop. On the other, which has an older install, the tool refuses to apply the agent.

The first thing to check is the version of Anthropic's `ant` CLI. `ant apply`, the command that creates or updates Managed Agents resources from repo files, needs `ant` 2.18.0 or later, because earlier versions can refuse to apply some agents and deployments.

```sh
ant --version
```

If the number is below 2.18.0, upgrade. On Linux, WSL and macOS, running the install script again upgrades to the latest release without sudo:

```sh
curl -fsSL https://platform.claude.com/install/ant.sh | sh
```

A CI machine that runs `ant apply` has the same minimum version.